**Interview questions on vault integrations, with model answers**

These prompts test practical knowledge of vaults in Claude Managed Agents. A vault holds one end user's third-party credentials and is in beta under the `managed-agents-2026-04-01` header.

**1. "A session lists a personal vault and a team vault in `vault_ids`. Both have a credential for the same MCP server. Which is used?"**
The one in whichever vault comes first in the list, since the first vault with a match wins.

**2. "Your service received `vault_credential.deleted`, but nobody deleted that credential. How?"**
Someone may have deleted its vault. A `vault.deleted` event is accompanied by one `vault_credential.deleted` per credential, and `vault.archived` likewise by one `vault_credential.archived` per credential.

**3. "What can a credential update modify?"**
Secret values and `display_name`. Environment variable credentials add `injection_location`, whose boolean `header` and `body` fields control where the secret is substituted in outbound requests. They merge individually, so sending `{"body": true}` keeps the current `header` value.

**4. "Name the call that validates an `mcp_oauth` credential outside Python."**
Rust uses `client.beta().vaults().credentials().mcp_oauth_validate(...)`, and C# uses `client.Beta.Vaults.Credentials.McpOAuthValidate(...)`. In PHP it is `$client->beta->vaults->credentials->mcpOAuthValidate(...)`, and in Java `client.beta().vaults().credentials().mcpOAuthValidate(...)`.

**5. "That call returned a `vault_credential_validation` object with `status: "invalid"`, `has_refresh_token: false` and `refresh.status: "no_refresh_token"`. Its `mcp_probe` has method `initialize`, status code 401, content type `application/json`, body `{"error":"invalid_token"}` and `body_truncated: false`. Interpret it."**
The MCP server rejected the token at the `initialize` handshake step, and the error body shown is complete. The credential held no refresh token with which to get a new access token. A status of `invalid` means prompting the end user to re-authorize; waiting and retrying is the response to `unknown`.